**Q: Which environment variable attaches extra HTTP headers to model calls on a self-hosted Claude Managed Agents server? I can't find one.**

None exists. The setting is `inference.headers`, and it can be set only in the server's YAML settings file. It has no default. It holds a map of header name to value, and the server adds those headers to every model call.

Put quotes around every fixed value. YAML doesn't read a bare `true` or `0042` as text, and the server refuses to start when it finds an unquoted value of that kind. Entries in the map look like this, with header names of your choice:

```yaml
x-team: "platform"
x-batch-traffic: "true"
```